The workflow integration audit is an exercise from the Scale stage chapter of Anthropic's Founder's Playbook. A founder asks Claude to help build the audit for the startup's top ten customers. Each customer's entry documents four things: the automations they've built, the integrations they depend on, the team workflows that run through the product, and the founder's estimate of their switching cost.